After a small edit, Ingrid's Claude Code plugin stopped loading for her whole analytics team. All she did was add a reminder for herself next to one of the values that users are prompted for:

```json
{
  "name": "report-tools",
  "userConfig": {
    "api_token": {
      "type": "string",
      "title": "API token",
      "description": "Token for the reporting API",
      "note": "rotate in spring"
    }
  }
}
```

The `note` key is the cause. In the plugin manifest, `.claude-plugin/plugin.json`, four kinds of object are strict: `userConfig` options, `channels` entries, `lspServers` configs and `monitors` entries. An unknown key inside any of them is an error, and the plugin doesn't load. This differs from the top level of the manifest, where an unrecognized field is merely stripped.

Ingrid should delete `note` and run `claude plugin validate` against the plugin directory to confirm the fix.